Three times now, a board-game publisher's developer has generated a fresh Notion token beginning with `ntn_` and saved it for the rulebook-editing agent. Each time the agent's connection to Notion's hosted tool server is refused, and a fourth attempt is tempting.

A new token of that kind won't help. An `ntn_` integration token authenticates against Notion's REST API. The Notion MCP (Model Context Protocol) server at `mcp.notion.com` uses a separate auth system, and the integration token will not work as a Claude Managed Agents vault credential for it, however recently it was issued.

Hosted MCP servers typically require OAuth bearer tokens. The developer should get OAuth tokens for the Notion MCP server and store them in the vault as an `mcp_oauth` credential, with `mcp_server_url` matching the `url` in the agent's `mcp_servers` entry. Claude Managed Agents then injects the token on connection and refreshes it automatically.